Someone who wants to look over Claude's code changes in a diff viewer, keep several sessions going side by side, and avoid working in a terminal is well matched to Claude Code Desktop. The same app provides computer use, through which Claude opens applications and operates the screen on macOS, provided the account is on a supported plan. Local Desktop sessions read the same settings, `CLAUDE.md` and `.mcp.json` files as local CLI and IDE extension sessions.